The "confident absence" is the second failure named in `computed-figures.md`, a shared rules file in Anthropic's Claude for Manufacturing plugin. It means declaring that a record does not exist after only one search, when the record was in fact there. The file gives two sample statements: "The sister machine has no bearing history." and "There is no PM plan in the library." It places this failure next to the first one it describes, in which a skill reports wrong numbers from memory.